A farm-equipment rental marketplace stored an admin token in its deployment tool's settings and forgot about it. When a teammate reruns the job that checks the company's Google Cloud bucket connection to Claude, each call comes back with status 401, although nobody touched the code.

The job calls the Admin API for customer-owned storage, the Enterprise Frontier Safeguards (EFS) feature, in beta on Claude Platform, that keeps a workspace's Sealed Safety Data in the customer's own bucket. Those requests use an access token with the `org:admin` scope, and that token is short-lived. It is a poor fit for a setting that is saved once and reused.

The response to a 401 is to get a new token, from an account with the admin role, and put it in `ANTHROPIC_AUTH_TOKEN`. This holds for cURL, the `ant` CLI, and the Anthropic SDKs alike.